BannerWise, the Claude-powered enterprise AI platform at Banner Health, received a Net Promoter Score of +64 in user surveys. The same surveys gave it productivity impact ratings of 8.9 out of 10 and recommendation likelihood scores of 8.7 out of 10. According to Anthropic's case study, 85% of respondents reported significant time savings alongside improvements in work accuracy and workflow efficiency.